**Q: Would switching sandbox type unlock MCP tunnels for us? We need Claude Managed Agents to reach a private MCP server in front of our ticket system.**

Sandbox type isn't the deciding factor; the platform is. MCP tunnels, which let Anthropic reach a private MCP server, are available only on the Claude API. There they work with either a cloud environment or a self-hosted sandbox. On Claude Platform on AWS or Claude Models on Google Cloud (Anthropic managed), neither option gives you tunnels. Self-hosting doesn't route MCP traffic through your worker either, because Anthropic is what connects to the agent's MCP servers. Claude Managed Agents is in beta, and MCP tunnels are in research preview and need an access request.